**Q: My gut says that forwarding every LLM scanner finding to our product engineers will backfire. Have other security teams seen that?**

They have. Anthropic's guide "Using LLMs to secure source code" reports the same lesson from multiple teams: send product engineers a pile of findings where a majority are non-exploitable, and they will lose trust in the reports and give up. Those teams also prioritize critical and high findings so engineers downstream aren't overwhelmed.

Other teams, Anthropic says, found a win by pointing the model at their existing backlog. That backlog held open findings from prior scanners, prior models and bug-bounty intake, and the teams cleared hundreds of stale items in days.